To keep a plant's average OEE (Availability × Performance × Quality) from being distorted by gaps in the data, a planned machine that has no data is listed as unreported rather than scored at 0%. It is dropped from the average, and the report states openly that the exclusion was made. These instructions to Claude come from `reference/oee.md` in the daily-production-report skill, which belongs to the Claude for Manufacturing plugin in the `anthropics/claude-plugins-official` repository.